**What kinds of things can I actually type to Claude once Macaly Cloud is added?**

The Macaly Cloud plugin's listing offers sample requests written in everyday language. Five of them are:

- "Build a website for my business and publish it."
- "Create a landing page with a signup form that saves leads."
- "Build a customer portal where clients can sign in."
- "Create a dashboard to track orders and inventory."
- "Add a database to my app so it remembers what users enter."

Most of these ask Claude for something new, while the last one extends an app that you already have.